When MCP servers from the global config are missing in a Claude Agent SDK session, check the setting sources list (`settingSources` in TypeScript, `setting_sources` in Python). Local-scope servers need `"local"` in it, and user-scope servers need `"user"`. The file holding them, `~/.claude.json`, is read no matter what the list contains, even if it is empty. To make the SDK use a different location for that global config, set `CLAUDE_CONFIG_DIR` in `env`.